**My backend consumes a Managed Agents event stream and only stores finished messages. If I skip the partial-text events, do I lose anything?**

No. In Claude Managed Agents, the partial-text events (`event_start` and `event_delta`) belong to live previews, a feature for showing assistant text while the model is still generating it. They are a display aid. The authoritative record is always the buffered `agent.message` event, which is emitted after the model request finishes.

A client that ignores previews still receives a stream that is complete and correct, so your backend can keep storing `agent.message` events and nothing else from the preview. The same rule applies to clients that do render previews: once the buffered `agent.message` arrives, its content replaces whatever text was accumulated from the deltas.